Directing a finance team's hours toward the judgment calls that need a human is the purpose Anthropic gives for bringing Claude Cowork into a finance workflow. To that end, the work Anthropic assigns to Cowork is the first pass at narrative along with the supporting schedules. This account of Cowork's place in finance work is presented in the on-demand Anthropic webinar "How finance teams use Claude Cowork".